**30fps for video, variable for screen share in the Zoom Meeting SDK**

A consistent 30fps at a fixed camera resolution is how the partner-built Zoom plugin's Windows Meeting SDK guide (anthropics/knowledge-work-plugins) describes video capture. The other kind of raw stream behaves less predictably. Its frames typically arrive at a lower rate than video, and that rate depends on the content being shown. Its dimensions can also shift during capture, such as after a window resize. That stream, with dynamic resolution and a content-dependent frame rate, is screen share capture.